**Running a project's containers in a Claude Code cloud session**

A project whose services run in containers can be started inside a Claude Code cloud session by asking Claude to run `docker compose up`. Image downloads are network traffic, so they follow whatever access level the session's cloud environment sets. Docker Hub and other common registries appear on the default allowlist of reachable domains. The tool behind all of this is Docker, which cloud sessions have pre-installed along with `docker compose`.